A grant writer at a nonprofit prepares each application in three steps. He looks up what the funder cares about, chooses past projects from an archive, and builds a budget from an internal cost sheet. His developer colleague wonders whether this should be one agent or several.

The shape of the work points to the multi-agent coordinator pattern in Claude Managed Agents (beta), in which a coordinator agent sequences specialist subagents and writes the result. The pattern fits a task whose steps each draw on a different source and a different kind of judgment.

A Claude Cookbook recipe from May 3, 2026 applies it to a sales proposal with the same structure: web research on the prospect's segment, case-study selection from a library, and pricing from an internal rules sheet. The grant application maps onto three specialists in the same way, one each for funder research, project selection and budgeting.